# Troubleshooting 400 and 404 errors on message threads with threshold compaction

Threshold compaction (beta) has the Claude Messages API summarize a conversation once input tokens reach a trigger. A message thread is an append-only conversation stored by the API. Threads accept the `compact_20260112` edit with `pause_after_compaction` set to `true` and no `instructions`, on the Claude API, Claude Platform on AWS, and Claude in Microsoft Foundry. After compaction, you create a new thread from the `compaction` block that holds the summary.

## The request returns a 400 error

* **Missing edit.** Any request that carries a `compaction` block needs the `compact_20260112` edit too.
* **Unsupported model.** A thread request with the edit fails on Claude Opus 4.5, Claude Sonnet 4.5, and Claude Haiku 4.5. Switch to a model that supports threshold compaction, such as `claude-opus-5-6`.

## The create request worked, but the continue request returns a 404 error

The API probably served the create request without storing it. Check three causes:

* **Block placement.** The block belongs in an `assistant` message that is first in `messages`. The request also must not end on an `assistant` message that holds anything other than the block.
* **Task budgets header.** With `task-budgets-2026-03-13`, the block might carry a value in `encrypted_content`, and a create request with such a block is served but not stored. Remove the header, or send the conversation without `thread` if you need task budgets.
* **Earlier messages kept for an async tool call.** When the block has a summary, a create request that retains the messages before it isn't stored as a thread, and nothing in the response reports this. Moving the call's turns after the block doesn't help either: a thread that begins at the block has no record of running calls and can't accept their later results.